Writing IAM policy JSON by hand is not the only way to let an AWS principal use Claude Platform on AWS, where Anthropic runs Claude and AWS handles authentication, access control, and billing integration. Standard IAM syntax can grant or deny specific API actions on specific workspaces, but AWS also provides ready-made policies for common access patterns. There are five of these managed policies, named `AnthropicLimitedAccess`, `AnthropicInferenceAccess`, `AnthropicSelfHostedEnvironmentAccess`, `AnthropicReadOnlyAccess`, and `AnthropicFullAccess`.